The Compliance API from Anthropic touches four kinds of data when it is disabled, and each reacts in its own way. Activity Feed events stop being recorded, though earlier events are kept. Access Transparency events, for enrolled organizations, are still recorded but can't be read. Local session transcript content, for Claude Enterprise organizations, isn't captured. Plugins, connectors, and connector requests can't be read through the Admin API with the `read:compliance_org_data` scope.